**Is there a Lorikeet plugin for Claude, or am I thinking of something else?**

You have it right. Lorikeet is listed as a plugin in the Claude marketplace on claude.com, at claude.com/marketplace/plugins/lorikeet. The listing carries the tagline "A universal concierge for complex businesses" and has an "Add to Claude" link, so you can add the plugin to Claude from that page. Beneath the tagline, the listing gives Lorikeet's own description of its platform, in which AI agents serve a business's customers across voice, chat and email. It then names the tools that the plugin provides, such as `whoami`, `list_workflows` and `list_guardrails`.